# The mock server in the anthropic-sdk-java test suite

Most tests in the anthropics/anthropic-sdk-java repository, home of the Anthropic SDK for Java, run against a mock server, a stand-in server that is generated from the OpenAPI spec. The URL of that spec is read from the file `.stats.yml`, so a contributor does not have to supply a path.

In the ordinary case there is nothing to set up. The test script starts a mock server and shuts it down when it finishes:

```sh
$ ./scripts/test
```

A contributor who wants one server to stay up across several test runs starts it first. `./scripts/test` detects a server started this way and reuses it. There are two ways to launch it:

```sh
$ ./scripts/mock --daemon   # background, on 127.0.0.1:4010
$ ./scripts/mock            # or in the foreground
```

The mock server is not the only possible target. Setting `TEST_API_BASE_URL` makes the suite run against something else.

The repository's CONTRIBUTING.md attaches a warning to all of this. Running without a mock server does not simply cause the suite to fail. Instead, a large number of tests never run at all, "so a green result is not meaningful." A passing run therefore needs a second look: the guide tells contributors to check that the test count looks complete.